**A customer sent me a one-line question. How long will the drafted reply be?**

It should be about one line. The inbox-manager skill in Anthropic's Small Business plugin instructs Claude to match the length of the incoming email, since padding a short reply to look thorough wastes everyone's time and reads as a template.

The skill also tells Claude to put the answer first. Customers ask specific things, and a reply that starts with pleasantries and reaches the answer in the third paragraph is one the owner ends up rewriting.